**Questions and answers: how one seller's tools spread through Anthropic's sales team**

*Who built the tools?*
Jared Sires, the subject of Anthropic's June 5, 2026 article "How one Anthropic seller rebuilt his team's workflows with Claude Code." When he joined in 2024 as a startup account executive, he had neither written code nor opened a terminal.

*How did the first tool catch on?*
Sires shared CLAFTS, his Gmail application for drafting customer replies with Claude, in Slack. Colleagues in the sales organization were using it within 24 hours and saw similar results. John Albert, a BDR (business development representative) who was regularly emailing customers past midnight, helped co-build it, and the rest of the business development team joined once they saw a teammate recovering hours each day.

*What happened to Sires's job?*
He became product manager of the go-to-market team, concentrating exclusively on finding problems in how the sales organization operates and building Claude-powered fixes. His tools automate customer communications, research customer backgrounds before calls and generate follow-up emails from meeting transcripts.

*How are the tools distributed?*
They ship with Claude Cowork as a Sales plugin that bundles skills and MCP connectors and installs in minutes. Within months of launch, roughly 80 percent of the sales org used it. New hires made up most of the remaining 20 percent, and Sires saw them as the next challenge, since faster ramping was the skills' purpose.

*What was he working on when the article appeared?*
He was experimenting with the Agent SDK and chaining workflows so that one Claude run's output becomes the next run's input.